Priya runs procurement for an analytics firm and is comparing two vendors. One relies on an add-on to the Model Context Protocol (MCP) that is not in the main specification, and she wonders whether that makes it an unofficial side project.

The label to check is the extension's stage. SEP-3392 (Extension Lifecycle, a Final MCP Process SEP created 2026-09-25) defines a Stable extension as a released, maintained part of the MCP ecosystem that lives outside the core specification. Being outside core is therefore part of the definition of Stable. Priya can confirm the stage by finding the extension's specification under `specification/stable/` in its `ext-<area>` repository.

A Stable extension leaves that stage in one of two ways: it is promoted to Core, becoming part of the core protocol, or it is deprecated.